The Convex Backend plugin, which Convex publishes on the Claude marketplace, is described in its listing as helping Claude design six kinds of things on Convex: schemas, server functions, auth, file storage, scheduled jobs, and real-time multiplayer features. That list of areas is the listing's claim about where the skill assists Claude.